**Working on the MCP Inspector's own code**

Ordinary use of the MCP Inspector web client, started with `--web`, relies on a built bundle: it is always present in the published package, while in a fresh source checkout it is missing and gets built on demand the first time the runner launches. Contributors who are changing the Inspector itself can have the Vite dev server run instead of that bundle. The option for this applies to web mode only and is named `--dev`, as in `mcp-inspector --web --dev`.